# Code review: a Python history builder for on-demand compaction

This Python helper builds `messages` for the first Claude API request after on-demand compaction (beta `compact-2026-09-04`) returns its signed `compaction` block. `summarized_count` is the number of messages that the compaction request carried.

```python
def adopt(history, block, summarized_count, new_user, redeclared_system):
    kept = history[summarized_count - 2:]
    return [
        {"role": "assistant", "content": [block]},
        redeclared_system,
        *kept,
        new_user,
    ]
```

**Approved: block placement.** The block leads the list as its own `assistant` message. The API would also take it as the first content block of the first kept message, but the `prefix_diff.py` diagnostic script checks kept turns only in the standalone form. It compares them with the earlier request by aligning on a kept thinking block that both requests carry.

**Change: the slice.** Subtracting 2 re-sends two summarized messages. The cut must equal the messages that were compacted. If the compaction request is in the capture, `prefix_diff.py` checks that the dropped range matches what that request carried.

**Change: the system message.** Re-declaring is right, because text instructions in `role: "system"` messages inside the summarized range stop applying at adoption, as do `tool_addition` and `tool_removal` blocks unless the block has `tool_changes`. The position is wrong: ahead of the kept turns it breaks their thinking.

```python
def adopt(history, block, summarized_count, new_user, redeclared_system):
    kept = history[summarized_count:]
    return [
        {"role": "assistant", "content": [block]},
        *kept,
        new_user,
        redeclared_system,
    ]
```

The corrected version retains every message appended since the compaction request, thinking included.